**Q: A client is late paying. Am I right that Claude can write the payment reminder through Legistry as well as the invoice?**

Yes. For invoicing, the Legistry connector lets Claude issue invoices (Rechnungen) and credit notes (Gutschriften), view open invoices, and create dunning notices, called Mahnungen in German. Its tool list includes `create_rechnung` and `create_mahnung`, named after the German words for an invoice and a dunning notice. In your case Claude could look through the open invoices of your GmbH or UG, find the one in question, and create the notice. Viewing happens without a prompt, while issuing an invoice or making any other change requires your permission first.